**Dependency installs in a project that includes the Agent SDK**

Ravi is building a travel-planning agent on Linux, and his project lists the Agent SDK among its npm dependencies. He uses Claude Code with the sandbox on, which restricts the commands Claude runs. He has always let Claude reinstall dependencies, and after an update he wants to know why that is no longer the right place to do it.

Claude Code 2.1.346, released December 11, 2026, changed the sandbox on macOS and Linux to keep Claude Code's own program read-only. The consequence applies to any project that installs Claude Code or the Agent SDK: the install or update of that package has to happen outside the sandbox.

Ravi opens an ordinary terminal in the project and runs it himself:

```bash
npm ci
```

He does the same whenever he updates the Agent SDK package, then returns to his sandboxed session.